`approve_each_round` is a field in `_state.json`, the state file of an eval hill-climbing loop that improves a Claude-powered app round by round against a fixed eval. It records who controls each round's change. In the default arrangement the loop applies the change and the app owner reviews the result afterward. The alternative shows each round's diff for a yes/no before that round runs. The default looks like this:

```json
{ "approve_each_round": false }
```